**Practice problems: planning cost work for Claude apps**

**Problem 1.** A document-summarizing service is moving from an older Claude model and prompt to a current one. It has an eval that scores summary quality, and its main goal is a lower bill with no loss of quality. Which procedure fits?

*Answer.* The eval-driven cost-reduction search. It is meant for apps whose central goal is reduced cost at equal-or-better quality and that have an eval to measure against, and a migration is its typical setting.

**Problem 2.** A second service has the same goal and no eval. Arrange its levers: model, batch, caching, effort, output, input trim, agent-loop hygiene.

*Answer.* It follows the no-eval checklist: caching, input trim, agent-loop hygiene, output, batch, effort, model. A model swap is the riskiest move when quality cannot be measured, so it goes last.

**Problem 3.** The first service's lead wants to begin with the model and effort comparison and return to the caching check and the prompt audit afterward. What is the objection?

*Answer.* The steps of the eval-driven search are worked in order. Each has its position because delaying it corrupts or wastes whatever is run in between, here the comparison itself.

**Problem 4.** A chat feature on the Claude Messages API must change effort partway through a conversation while keeping its prompt cache. What is the option, and what limits it?

*Answer.* The per-message form of effort keeps the cache, whereas changing the top-level effort can invalidate it. The per-message form applies only on the models and `thinking` settings that accept it.